**Q: Our company's data is scattered across several databases owned by different departments. I figured an internal chatbot could only talk to one of them. Is that a hard limit?**

Not with MCP (Model Context Protocol). MCP, an open-source standard for connecting AI applications to external systems, can enable an enterprise chatbot to connect to multiple databases across an organization. The payoff for your colleagues is that they can analyze data using chat: they ask the chatbot, and it reaches the connected databases. Databases are one of the data sources MCP is designed to connect, so a chatbot spanning several departments' databases is a use case that MCP can support.